**`BetaMessageParamClearAt` gets a new name in Go v2, and `ClearAt` a new home (Claude API)**

`BetaMessageParamClearAt` was a type in v1 of the Go SDK. In v2 (API version `2026-10-21`), the names of that type and of its constants start with `BetaSystemMessageParamClearAt`. The rename follows the field: `ClearAt`, together with `OutputConfig`, moved from `BetaMessageParam` to `BetaSystemMessageParam`, the type for beta system messages. The C# SDK v13 places the two members the same way, on `BetaSystemMessageParam` only.